`hover` is a browser toolset action in the Claude Messages API that moves the cursor to a coordinate or an element without clicking. Its input type, `BrowserHoverInput`, has a `target` field and an optional `tab_id`. The `target` is a `BrowserClickTarget`, which says where to act: either a viewport coordinate or an element reference. A coordinate gives `x` in pixels from the left edge of the viewport and `y` in pixels from the top edge, as in this input:

```json
{
  "target": { "type": "coordinate", "x": 120, "y": 300 }
}
```